An in-house litigation counsel who has a new dispute to track needs a way to add it to the portfolio of matters already under management. In the litigation-legal plugin of Anthropic's claude-for-legal repository on GitHub, phrases such as "new matter" and "intake this matter" are the intended triggers for that work. The skill that handles it is `matter-intake`, run with the command `/matter-intake`. A matter name may follow the command as an argument, but it is not required.